A ferry operator's booking kiosks run on C#, while its customer forum is a PHP application. Both teams want to add Claude features, and both have started writing their own HTTP wrappers around the Claude API. A lead developer asks whether Anthropic publishes client libraries for these languages.

It launched one for each in 2025. The PHP SDK arrived first, in beta, on August 27, 2025. The C# SDK followed in beta on September 8, 2025. Both are hosted on GitHub:

```
https://github.com/anthropics/anthropic-sdk-php
https://github.com/anthropics/anthropic-sdk-csharp
```

An SDK is a client library for calling the API from a given language, so the forum team can start from `anthropics/anthropic-sdk-php` and the kiosk team from `anthropics/anthropic-sdk-csharp`. Each SDK was a beta at its launch, which the lead developer should note when presenting the choice to the two teams.